Turning research on similar trials into actionable insights means answering five questions. Which design, comparators, blinding and phases are most common? Which primary and secondary endpoints are used, and how and when are they measured? What sample size range appears by phase or study type, with what powering considerations? How long are treatment, follow-up and the whole study? Which inclusion/exclusion criteria, age ranges and disease severity define the population? These five headings (study design, endpoints, sample size, duration, population) organize Claude's analysis in the research step of the clinical-trial-protocol skill in Anthropic's healthcare plugin.